**A teammate says the Claude Docs download is a full backup, comment threads and revisions included. True?**

No. The Compliance API's Claude Docs download, which is in beta for Claude Enterprise organizations, covers only the document's current text. A call to `GET /v1/compliance/apps/code/artifacts/{artifact_id}/content?multi_file_format=zip` returns a ZIP archive, and inside it is one Word (.docx) file for every tab that holds text. Three things are left out of the archive: comments, uploaded files, and edit history. A document with four text tabs and a long comment thread therefore unpacks to four .docx files and no comments. Treat the result as a snapshot of the text at download time.